**Required context for an impact report with Claude**

The required context for an impact report is the organization's program metrics, uploaded to Claude as spreadsheets (XLSX files, for example), databases or documents. This material typically includes:

- participant enrollment and demographics
- attendance or engagement tracking
- pre/post assessment scores, meaning results measured before and after the program
- volunteer or staff hours
- program satisfaction surveys
- financial data: revenue sources, expenses and cost per participant
- qualitative feedback from participants or families

Claude uses these files to analyze outcomes, identify patterns and build narratives around real results.